**The three `409` responses of a served-version change**

`409` from `POST /v1/organizations/plugins/{plugin_id}` in the Claude Enterprise Plugins API comes in three forms. `scan_pending` means that content scanning is on and members cannot be served the version; `400 scan_failed` also rejects such versions. With no `error_code`, an upload to the plugin or another served-version change is in progress, so retry shortly. `skill_name_taken` means the plugin is in the library marketplace and an organization skill now uses the name of a skill in that version. Choose another version, upload one with the skill renamed, or remove the organization skill in claude.ai.